A `tool_result` block carries a tool's output back to Claude through the Claude API, with `tool_use_id` matching the `id` of the `tool_use` block it answers. In the Claude Cookbook latency guide's baseline agent loop (Python), a reply that requests several tools gets all its results in one user message, in call order. Results that are errors also carry `"is_error": True`; the cookbook's simulated tools signal errors with an `ERROR: ` prefix.

```python
blocks = [
    {"type": "tool_result", "tool_use_id": b.id, "content": r}
    | ({"is_error": True} if r.startswith("ERROR: ") else {})
    for b, r in zip(uses, results, strict=True)
]
history.append({"role": "user", "content": blocks})
```

`uses` holds the `tool_use` blocks and `results` their outputs.